Tomasz is adding OAuth protection to an MCP server for a customer whose login service gives each organization its own address, `https://auth.example.com/tenant1`. He has been gluing `/.well-known/...` onto the end of that address by guesswork to find the server's settings.

In MCP authorization (protocol version 2026-07-28), that address is the issuer, and the settings document is the authorization server metadata. Where the issuer's path goes depends on the discovery standard. Under RFC 8414, the well-known segment comes first and the path follows it:

```
https://auth.example.com/.well-known/oauth-authorization-server/tenant1
```

Under OpenID Connect, the path usually comes first and the well-known segment is appended:

```
https://auth.example.com/tenant1/.well-known/openid-configuration
```

Tomasz puts whichever URL his authorization server serves into `METADATA_URL` in the TypeScript or Python example server, or `metadataUrl` in the C# one.